Staff at a regional office complain that their Claude sidebars are crowded with months-old chats. The tenant administrator wants anything idle to disappear on a schedule, and he has found a key named `chatSessionRetentionDays` that looks right.

In Claude Desktop on Claude for Government, administrators cannot have idle conversations deleted automatically. The Config page has no setting for it. Session retention keys such as `chatSessionRetentionDays` belong to other Claude Desktop deployments and do not apply to Claude for Government, so he should leave them out of the configuration profile.

The cleanup is available to the users themselves. Each user can delete inactive chats and Cowork tasks (Cowork is the mode for longer tasks with a local workspace folder) in bulk, so the administrator's practical step is to tell staff about that option.